**Q: Who in our Claude Enterprise organization is allowed to switch on the merged chat and Cowork experience for everybody, and does it really reach everybody? A colleague says she still sees the old version.**

An Owner or Primary Owner turns on Chat and Cowork unified for the whole organization. That enables the new unified Claude experience for members with the User, Admin, Owner or Primary Owner role. Members on a custom role get it only if their role also includes Chat and Cowork unified.

Have your colleague refresh the Claude app first, which is the step for anyone who doesn't see the new experience right away. If she is on a custom role, check that the role includes the setting.